Three copies of a podcast network's show-notes procedure have drifted apart. Producers use one on claude.ai, engineers use another in Claude Code, and the publishing service calls a third through the Claude API. Each group edited its own copy, and nobody knows which is correct.

The procedure is a custom Agent Skill, a directory containing `SKILL.md` and any bundled files. Custom Skills do not sync across those surfaces, so an edit on one never reaches the others.

For an organization deploying Agent Skills on several surfaces, Claude Platform's guidance is to maintain the Skill source files in Git as the single source of truth and to implement its own synchronization process. The network merges the three copies into one Git folder and accepts edits only there. It then builds a release routine that updates the API, claude.ai and Claude Code separately from that folder.